When a request could mean more than one thing, some of Anthropic's demos show Claude, running on "Opus High," checking with the user first. Three ambiguities are illustrated: two headcount plans competing to be the plan of record for a budget roll, three CRM accounts all named Meridian, and a quarterly business review (QBR) with no stated quarter or audience. In the last case Claude asks "Q2 just closed — that one, or the quarter in flight?" and the user answers "Q2. Ours." These illustrative exchanges appear on the Claude product overview page.